A developer maintains an in-house LLM gateway, the proxy between Claude Code and the model provider, that replaces upstream errors with friendlier text. Whenever the upstream refuses reasoning carried over from earlier turns, he sees Claude Code send two more requests before the session recovers.

His rewrite hides the cause. Facing an unrecognized `400` or `422` on a request with earlier `thinking` or `redacted_thinking` blocks, Claude Code can retry unchanged and then without the blocks. He has two fixes. The gateway can forward the upstream's error bodies unmodified, or, when the upstream rejects a thinking signature, it can put this token in the rewritten message:

```text
capability_rejected: thinking_signature
```

Either way, Claude Code recognizes the rejection and sends a single retry without the earlier thinking blocks, keeping them out of later requests. New responses still include thinking.